**The Scale Stage of an AI-Native Startup**

Anthropic's guide "The Founder's Playbook: Building an AI-Native Startup" places the Scale stage after three earlier ones: Idea, MVP and Launch. At Scale, according to the guide, the founder's role re-centers from builder to public-facing executive. The product remains central, but more of the founder's daily work concerns the company itself. Attention has to stretch to new activities such as analyst briefings and IPO roadshows, while the founder still tries to keep the lean, AI-centered structural advantage that the startup has had.

The size of the business changes too. The guide describes a move from thousands of users to millions and from one market to many. In earlier stages a founder could feel the way through growth by staying close to users and correcting course with data from tight feedback loops and a dose of instinct. At Scale, the aim becomes systematic growth that mature organizational operations sustain.

For an AI-native company, the guide sets a further goal: a defensible moat, meaning an advantage that is hard for others to replicate, built through accumulated depth. That depth has three sources. One is the expertise built into the product. Another is how deeply the product integrates with the other tools and platforms its users rely on. The third is proprietary system data and workflows.

All of this takes place under closer outside examination. Public investors, analysts, regulators, enterprise procurement teams and acquirers bring more pressure and more skepticism at this stage, the guide says, because the stakes are higher. What they examine goes beyond the product's capabilities to the governance, compliance posture, financial controls and strategic narrative surrounding it.